Priya is building a small scheduling tool for a tutoring company, and she wants each tutor to sign in with their own Zoom account while her app keeps the authorization details in a MySQL database. Browsing Anthropic's knowledge-work-plugins repository on GitHub, she finds the partner-built Zoom plugin for Claude and opens `skills/oauth/examples/user-oauth-mysql.md`, expecting working code.

That page holds no implementation. It sends her to two places instead. The first is `concepts/oauth-flows.md` in the same oauth skill. The second is a set of four official Zoom sample repositories on GitHub:

- https://github.com/zoom/oauth-sample-app
- https://github.com/zoom/server-to-server-oauth-token
- https://github.com/zoom/server-to-server-oauth-starter-api
- https://github.com/zoom/user-level-oauth-starter

For implementation details, Priya reads the oauth-flows concept file and looks through those Zoom samples.